**Avoiding the provider's review behind a Claude apps gateway**

Devices configured by a Claude apps gateway (Claude Code's included gateway server) can't have **Server-side Auto mode checks** turned off, so avoiding the provider's review means giving up Auto mode in Claude Desktop. Everyone served by an edited policy loses the mode. One case remains: from Claude Desktop 19.28495.1 on, a **Manual** mode session in the Claude tab continues to request the review. To make the change, edit the `desktop` block in every policy serving those devices so that `autoModeEnabled` is `false`.